**Lab exercise: finish a turn that the server paused**

*Goal.* Using the Anthropic Python SDK and `claude-opus-5-6`, complete a Messages API turn that ended with `stop_reason: "pause_turn"`. The API returns that value when its server-side sampling loop, which runs server tools such as web search, uses up its iterations. The default allowance is 10 for each request. The requests below don't enable Resumable Messages (beta), and the response is assumed to have no `container`.

*Starter code.*

```python
import anthropic

client = anthropic.Anthropic()
tools = [{"type": "web_search_20250305", "name": "web_search"}]
question = {"role": "user", "content": "Compare recent reviews of home espresso grinders"}

response = client.messages.create(
    model="claude-opus-5-6",
    max_tokens=4096,
    tools=tools,
    messages=[question],
)
```

*Task.* Write the branch that lets Claude carry on.

*Solution.*

```python
if response.stop_reason == "pause_turn":
    continuation = client.messages.create(
        model="claude-opus-5-6",
        max_tokens=4096,
        tools=tools,
        messages=[question, {"role": "assistant", "content": response.content}],
    )
```

*Marking notes.*

- The original question stays first in `messages`.
- `response.content` goes back whole. A solution that keeps only the text, or removes a `server_tool_use` block because it has no result block, loses the mark.
- The `assistant` message comes last. Appending a user message such as "keep going" is wrong.
- The second call passes the same `tools` as the first.

*Extension question.* What changes if both requests enable Resumable Messages? The paused response is then continued with its resumption token instead of the pattern above. A continuation request that has the beta enabled but carries no token can fail with a 400 error.